An internal help bot for a security operations team sends the same long runbook at the top of every question. The developer notices that this repeated text dominates the input cost on Claude Mythos 5.2, a model limited to verified organizations.

Prompt caching fits, because reading cached content costs far less than the $8 per million tokens (MTok) of regular input. Claude Mythos 5.2 has three caching prices:

| Operation | Price |
| :-- | :-- |
| 5-minute cache write | $10 / MTok |
| 1-hour cache write | $16 / MTok |
| Cache read | $0.20 / MTok |

For a 100,000-token runbook, regular input costs $0.80 per question. Writing it to the 5-minute cache costs $1.00, writing it to the 1-hour cache costs $1.60, and each cache read costs $0.02. Either write costs more than plain input, and the cheap reads repay the difference.